**Is there a way to have my proxy look up hostnames rather than Claude Code doing it?**

Yes, as an opt-in. Setting `CLAUDE_CODE_PROXY_RESOLVES_HOSTS` to `1` allows the proxy to perform DNS resolution in place of the caller, which suits environments where hostname resolution should be the proxy's job.

```bash
export CLAUDE_CODE_PROXY_RESOLVES_HOSTS="1"
claude
```

Placement matters in one case. Host platforms that embed Claude Code and manage its model provider routing set `CLAUDE_CODE_PROVIDER_MANAGED_BY_HOST`. When that variable is set, put `CLAUDE_CODE_PROXY_RESOLVES_HOSTS` in the environment of the process that starts Claude Code.